**A tan bubble in light mode, a brown bubble in dark mode**

Your messages in the Claude Desktop app's Code tab can switch between a tan bubble (`#d9c4a0` with `#2a241d` text) and a brown one (`#4a3a2b` with `#f0e7d7` text) depending on the mode. A Claude Code colors mod does this with two `Object.assign` lines in its `register.js`, written after `makeColors` produces `theme` and before `register` is defined:

```javascript
Object.assign(theme.inputs.light, { 'bg-user-message': '#d9c4a0', 'text-user-message': '#2a241d' })
Object.assign(theme.inputs.dark, { 'bg-user-message': '#4a3a2b', 'text-user-message': '#f0e7d7' })
```

The result shows once the mod sits in `~/.claude/skills/` with no other theme mod beside it and you send a message in a fresh local session. The colors doing the work are `bg-user-message` and `text-user-message`.